In a nightly CI job, Dmitri runs `claude -p` with an extension that posts a summary to his team's tracker at the end. Some nights the summary never arrives, because the process exits while the upload is still in flight.

The fix is `$.session.waitUntil`, added for mods in Claude Code 2.1.333 (November 30, 2026). A mod is plugin code that works through Claude Code's `$` API. When a mod registers work with `$.session.waitUntil`, `claude -p` runs and SDK runs wait for that work at exit.

The wait is capped at 30 seconds. Dmitri registers the upload with `$.session.waitUntil` and keeps the summary small enough to send within that window, since the run won't hold longer than 30 seconds for it.